Typed parameter values replace keyword arguments once organization management code moves from the Python SDK to the Go SDK. For the Claude Admin API member list, the limit goes into the `Limit` field, wrapped as `anthropic.Int(10)`, of a type named `anthropic.BetaOrganizationUserListParams`. One method also gets renamed in the move. The request for organization info (`GET /v1/organizations/me`), which Python spells `client.beta.organization.retrieve()`, is `client.Beta.Organization.Get(ctx)` in Go.